# Troubleshooting: a Python Agent SDK script ends badly

These entries apply to single-shot `query()` calls in the Claude Agent SDK for Python, where the last message of a run is a `ResultMessage` and its `subtype` field reports how the loop ended.

**Symptom: a traceback appears right after the script reports a limit.** The call raises on purpose after it yields an error result. Wrap the `async for` loop in a try block so that the script exits cleanly.

**Symptom: an exception appears and no result branch ran.** Connection or process failures produce no result message, so only the `except` clause sees them.

**Symptom: the script announces success but prints error text.** The subtype `success` with `is_error` true means that `result` holds an error. Test that combination first, and treat only plain `success` as final output.

**Symptom: printing the cost fails.** `total_cost_usd` can be `None`, so check it before formatting.

The loop below covers all four cases. It also separates `error_max_turns` (turn limit hit) from `error_max_budget_usd` (budget limit hit), sends every other subtype to a default branch, and keeps `message.session_id` for resumption.

```python
from claude_agent_sdk import query, ClaudeAgentOptions, ResultMessage


async def run_agent():
    session_id = None
    try:
        async for message in query(
            prompt="Fix the failing auth tests",
            options=ClaudeAgentOptions(max_turns=30),
        ):
            if isinstance(message, ResultMessage):
                session_id = message.session_id
                if message.subtype == "success" and message.is_error:
                    print(f"Error: {message.result}")
                elif message.subtype == "success":
                    print(f"Done: {message.result}")
                elif message.subtype == "error_max_turns":
                    print(f"Hit turn limit. Resume session {session_id} to continue.")
                elif message.subtype == "error_max_budget_usd":
                    print("Hit budget limit.")
                else:
                    print(f"Stopped: {message.subtype}")
                if message.total_cost_usd is not None:
                    print(f"Cost: ${message.total_cost_usd:.4f}")
    except Exception as error:
        print(f"Session ended with an error: {error}")
```